A timeline view at a tide-forecasting startup shades periods when Claude event recording was switched off, and it hides anything dated inside the shaded area as probable bad data. A reviewer notices that real entries are disappearing.

The filter is too broad. While the Compliance API is off, other activity is not recorded in the Activity Feed, its record of who did what and when, but two exceptions exist:

- The `org_compliance_api_settings_updated` activity for the disable itself is recorded when the Compliance API is turned off in Claude Console.
- Access Transparency events are recorded even while the Compliance API is off, if the organization is enrolled in Access Transparency.

The developer removes the filter and displays both kinds as valid entries. The shading stays, since everything else from the off period went unrecorded and can't be recovered later.